`md5`, `mime_type` and `size_bytes` are fields of `ProjectFile`, the binary file object in the Claude Compliance API's List project attachments response. All three describe the file's preferred downloadable variant: `md5` is its lowercase hex MD5, `mime_type` is its MIME type, and `size_bytes` is its size in bytes. When a value is not recorded, `md5` and `size_bytes` are null, and `mime_type` is `application/octet-stream`. For authoritative values, use the per-file `/metadata` endpoint.